Google Cloud already issues identity tokens to the workloads of a solar-panel monitoring company. Its engineer wants those tokens to serve as proof of identity when the software linking Claude agents to a private inverter-data MCP server starts up, but his Anthropic organization has no record of that provider yet.

He is setting up programmatic access for MCP tunnels on Claude Platform (research preview). This mode lets the tunnel stack authenticate to the Tunnels API through Workload Identity Federation, and it needs a registered OIDC issuer for the identity provider the stack presents tokens from. Examples are a Kubernetes cluster, AWS IAM, Google Cloud, or GitHub Actions.

If the organization has none, he registers one on the **Issuers** tab of the Workload identity page in the Claude Console, at `platform.claude.com/keys/workload-identity`. He also needs a federation rule with the `workspace:manage_tunnels` scope.